**Q: Deals and the products on them: which Salesforce objects, which fields?**

Two sObjects (Salesforce record types) cover this in the `salesforce-api` skill reference from the `anthropics/claude-tag-plugins` repository. For `Opportunity`, the common fields are `Name`, `Amount`, `StageName`, `CloseDate`, `Probability`, `Type`, `LeadSource`, `AccountId`, `OwnerId`, `IsClosed`, `IsWon` and `ForecastCategory`. For `OpportunityLineItem`, the list is `OpportunityId`, `Product2Id`, `PricebookEntryId`, `Quantity`, `UnitPrice` and `TotalPrice`. So stage, amount and close date sit on the opportunity, while quantity and the unit and total prices sit on the line item. A SOQL query for line items looks like this:

```
SELECT OpportunityId, Product2Id, Quantity, UnitPrice, TotalPrice
FROM OpportunityLineItem
```